A sales manager, Olu, reports that the Claude app on his work Mac will not move to the newer version his colleagues have. The technician finds `Claude.app` in `/Applications` and confirms that Olu can write to that folder, yet the update still fails.

Folder access alone is not enough. When Claude Desktop for macOS is installed in `/Applications`, the system Applications folder, a user needs administrator access and write permissions to all of the following in order to update it:

- `/Applications`
- `Claude.app`
- all contained files

The technician should confirm that Olu has administrator access and then check write permissions on the app and the files inside it. Claude Desktop can also be installed in `~/Applications`, the user's own folder, where users can update without administrator privileges.